`profile_path` is the location of the plant profile that Claude for Manufacturing's daily-production-report skill reads the floor layout from. If the plant setup page cannot be saved while the floor view (the skill's plant schematic) is being set up, the layout stays in the current task's `profile_path`, and the skill tells Claude to say that it lasts only for that task. One outcome the floor view aims to prevent is a layout that exists only in the task where it was set up, leaving every new thread to start from nothing.